**Q: I assume the annotation skill in the TDengine IDMP Plugin treats all annotations as one thing, whether they sit on an element or on an event. Correct?**

No, it draws a line between the two. The idmp-annotation skill, included in the TDengine IDMP Plugin on the Claude plugin marketplace, is used to read and write element annotations, and it keeps element annotations separate from event annotations. Its marketplace description says: "Use it to read and write element annotations while keeping element annotations separate from event annotations." So both reading and writing are covered, and element annotations are what the skill reads and writes.